MCP, as Fastmail explains it in its Claude marketplace listing, is an open standard for how AI clients talk to external data and tools. Fastmail adds that the standard is "not tied to any one AI provider". The explanation accompanies Fastmail's own MCP server, which is offered for Fastmail customers and accounts.